When a privilege call depends on a subjective test, the designation should remain on the document and an attorney should decide. Entries that do not fall confidently on either side therefore land in an uncertain category, marked ✅ + ⚠️ for "keep and flag," which serves as the fallback for everything unclear. Anthropic's privilege-log-review skill, in the claude-for-legal litigation-legal plugin, sets this rule and instructs Claude that its own reading of such a test is not grounds for withholding a designation.